# Timeline and status of the MCP Filesystems Working Group

The Filesystems Working Group was chartered to bring filesystem semantics to Resources in the Model Context Protocol (MCP). Its charter went through three dated versions.

- **2026-08-24.** The initial charter was recorded.
- **2026-09-10.** The scope was broadened to filesystem semantics.
- **2026-10-27.** Search, bulk reads and typed errors were added to the resource scope.

## Where the work stood after the 2026-10-27 change

Two items were active, and both were at an early stage:

| Item | Status | Target date | Champion |
| - | - | - | - |
| SEP: Filesystem Operations for Resources | Ideating | none set | to be determined |
| Take up SEP-2571 with its author | Ideating | none set | to be determined |

A SEP is a proposal concerning the MCP specification. Although it appears second in the table, SEP-2571 comes first in practice: engaging its author is named as the group's first act. The reason is overlap with the group's own scope. SEP-2571, "Resource Submission for Agent Coordination", proposes `resources/create` and `resources/delete`, so it already covers two of the write operations that the group has to define.

The meeting schedule was also unsettled. A biweekly Working Session lasting 60 minutes was listed, with technical discussion and proposal review as its purpose, but the cadence was marked provisional and open to change once the first working session sets it.